**`/effort max` in Claude Code**

`/effort max` is a command in Claude Code, Anthropic's AI coding agent, that raises reasoning depth to the top of the effort scale. At this level Claude takes longer and explores more branches of a problem, which makes its answer more likely to hold up under scrutiny. Enter the command first and describe the problem afterward:

```
/effort max
```

Because responses are slower, the setting is best saved for hard problems where being wrong would cost an afternoon, such as a bug that has already beaten you twice.